Whether autonomous agents depend on one another's discoveries decides between two patterns in Anthropic's April 10, 2026 post on multi-agent coordination. In a codebase migration, each worker handles its own service and a coordinator combines results at the end, which suits agent teams. In research synthesis, an academic agent's discovery of a key researcher matters immediately to an industry agent. That real-time exchange, or any point where workers must talk to each other beyond handing in final results, favors coordinating through a common store, the pattern called shared state.